# Design note: how Claude's monthly recap is generated and presented

The monthly recap is a page called Reflect in Claude's Settings, available on Free, Pro, Max and Ultra plans with memory on. It is meant to show a person their patterns of use without judgment. Four properties shape how it behaves.

**Generation on request.** Enabling memory makes the recap available but does not produce one. Creation happens when the person opens it, by selecting "View" under **Reflect** in **Settings > Wellbeing** or by visiting **Settings > Reflect** in the older Settings layout. Someone who doesn't open the page gets no recap.

**No charge against limits for reading.** Looking at the recap leaves the plan's usage limits untouched. The page also offers suggestions, and a conversation begun from one of them is an ordinary chat that counts toward usage in the normal way.

**Generated text can be wrong.** The opening summary and the breakdown of topics are written by Claude from the person's chats and from their sessions and tasks in the cloud. A percentage or a piece of the narrative may occasionally be inaccurate as a result. Two thumbs at the bottom of the page let the reader rate the recap and flag anything that looks mistaken.

**Care with difficult subjects.** Topics normally come with a short description and a percentage. Sensitive or distress-related topics are the exception: the recap is designed neither to lead with them nor to list them with counts or percentages. Where appropriate, the page shows support resources alongside the recap.